Claude's reply in a beekeeping app contains two calls: one to the app's hive-weight function and one to web search for nectar-flow forecasts. The developer plans to answer both, with an empty placeholder for the search. That placeholder should not be sent. Web search is a server tool, run by the Claude API, and here it is waiting in a `server_tool_use` block until the client tool (the app's own function) is answered. The follow-up user message holds only `tool_result` blocks, one per client `tool_use` block:

```json
{
  "role": "user",
  "content": [
    {
      "type": "tool_result",
      "tool_use_id": "toolu_01PjgRJLbXrXEMZwDNYLnBqk",
      "content": "Hive 3 weighs 41 kg"
    }
  ]
}
```

The API adds this result to Claude's unfinished turn, runs the waiting search itself, and continues.